**Q: Which user field in Cowork telemetry lines up with the IDs from Anthropic's admin APIs?**

That is `user.account_id`. In the OpenTelemetry events that Cowork exports on Team and Enterprise plans, it holds the account ID in the tagged format that Anthropic admin APIs use, so a value looks like `user_01BWBeN28...`. Two similarly named attributes are different things: `user.account_uuid` is the user's account UUID, and `user.id` is an anonymous device or installation identifier. You will find `user.account_id` on first-party deployments only. A third-party deployment omits it and exports the signed-in user's identity as the `enduser.id` resource attribute instead.